**Am I right that the lead-finder chat summary tells you how many companies were rejected as well as how many were kept?**

Yes. In Anthropic's Small Business plugin, the lead-finder skill's output template opens the chat summary with the company count and one sentence on what the customer profile turned out to be. It ends with a block headed "About this list", which states how many of the owner's customers the list was built from, the profile in one line, whether sourcing was via Apollo or web research, how many companies met the bar, and how many more were cut for weak fit:

```
### About this list

Built from <n> of your customers. Profile: <one line>.
Sourced via <Apollo | web research>. <count> companies met the bar; <n> more
were found and cut for weak fit.
```